**The nullable `amount` of a spend limit**

`amount` on a spend limit in the Claude Enterprise Admin API is a string in minor currency units, and it is nullable. Two values have special meanings that are opposites: `null` means unlimited, with no limit at all, and `"0"` means usage credits are disabled for that member. The API is in public beta and is available to organizations on Enterprise plans with usage credits enabled.